**Which Plugins the Delete Plugin endpoint can reach**

`DELETE /v1/organizations/plugins/{plugin_id}`, the Delete Plugin endpoint of the Plugins API for Claude Enterprise organizations, works on Plugins under either kind of ownership. The Plugin may belong to the organization, or it may belong to a member, even a member who has since left the organization. That reach calls for care, since deletion is permanent. Do not delete a Plugin only because your pipeline did not create it: a member or an administrator might have added it in claude.ai.